The lead of a small mobile team at a logistics company is comparing add-ons for Claude. His question is about scope: he would like one plugin that spans the whole Android workflow, and he needs to know how much a single candidate covers before asking his engineers to try it.

For Replicant MCP, an Android MCP server in the Claude marketplace, the count is 14 tools across 6 categories. The plugin's own listing describes this set as being for "complete Android development automation", so the word "complete" is the listing's claim.

He can check that claim against the tool names. They are `adb-device`, `adb-app`, `adb-logcat`, `adb-shell`, `emulator-device`, `gradle-build`, `gradle-test`, `gradle-list`, `gradle-get-details`, `ui-query`, `ui-action`, `ui-capture`, `cache` and `rtfm`. Setting those 14 names beside his team's daily tasks gives him a first view of the fit.